**Questions and answers: identity, flows, and memory in `/scaffold-commerce-agent`**

These answers describe the design laid out by `/scaffold-commerce-agent`, a command in the commerce-builder Claude Code plugin (anthropics/commerce-agents) that scaffolds shopping and merchant agents.

**Who handles backend credentials?** The host resolves them from the session, and the backend attaches them server-side. A credential is a service credential or a user token exchanged by the deployment's gateway.

**Where is the order of a multi-step flow enforced?** In the backend. When steps must run in a fixed order (verify, then credit check, then submit, for instance), the backend holds the state and an out-of-order call is refused.

**What happens when a guest signs in?** A new session starts.

**What if the identity question goes unanswered?** The scaffold binds a fixed development principal, a stand-in for the user or merchant identity, at session start. It leaves a TODO naming the future source of identity and relies on the server's clock.

**Is memory switched on?** Yes, by default. The memory question sets `enable_memory`. Two related fields, `memory_retention_days` and `memory_blocked_patterns`, belong to `BaseAgentConfig` in `commerce-common/commerce_common/config.py` and change only if the user names values. The memory-personalization flow is a separate matter: under the identity default it remains unindexed until a real principal exists.

**Which other flows can be left unindexed?** Each role has five flows, all copied and indexed by default, and a smaller v1 copies the five while indexing only its subset. Any flow whose tools depend on a system that is not wired or is absent stays out of the index. Purchase-research opens with `search_policies`, and customer-care requires orders and policy content.